`/remote-control`, or `/rc`, works in the Code tab of the Claude Desktop app, in either a local session or an SSH session. Typing it in the prompt box starts Remote Control, the Claude Code feature for continuing a session from a phone, tablet, or browser. Once the session connects, it shows up in the session list at claude.ai/code. To disconnect, run `/remote-control` again.

```text
/remote-control
```